When the control panel of a podcast studio's web app opens, it has to show the right label at once: capturing, on hold or off. Amara, who maintains the app on the Zoom Video SDK for Web, needs to ask for the present state directly.

`getCloudRecordingStatus()` on the recording client (the object from `client.getRecordingClient()`) returns the current status. It is compared with the three `RecordingStatus` values imported from `@zoom/videosdk`. The cloud recording guide in the Zoom plugin, which is partner-built and kept in Anthropic's knowledge-work-plugins repository, does it with a switch:

```javascript
import { RecordingStatus } from '@zoom/videosdk';

const status = recordingClient.getCloudRecordingStatus();

switch (status) {
  case RecordingStatus.Recording:
    console.log('Currently recording');
    break;
  case RecordingStatus.Paused:
    console.log('Recording paused');
    break;
  case RecordingStatus.Stopped:
    console.log('Not recording');
    break;
}
```

Amara replaces each log line with the code that sets her label.